Text in Claude Code's prompt box can change even though nobody typed an edit. A recalled history entry does this, and so do a clear, an undo and a plugin's fill. Since version 2.1.300, a mod can learn of these non-typed changes through a dedicated hook that is raised for them, named `prompt.change`.